Computer use gained support for Claude Opus 4.8 on May 28, 2026, the day the model launched. Two other Claude Platform features did the same on that date: the advisor tool and task budgets. Developers who built with any of the three could use it with `claude-opus-4-8` from the model's first day of availability.